An admin pulls a day's Claude Code report and notices that three active engineers are missing. One explanation to check is how they signed in. When a person logs in to Claude Code with a subscription plan such as Max, Pro, Team or Enterprise, the activity is attributed to their claude.ai organization. The Claude Code Analytics API doesn't return that activity, so those engineers' subscription sessions won't appear in its results.